**Design note: where MCP settings live in Claude Managed Agents**

Model Context Protocol (MCP) servers give an agent standardized access to third-party services, with GitHub, Asana and Linear as examples. Managed Agents divides their configuration between two objects. The agent, at creation, lists servers in `mcp_servers`. A vault holds the OAuth credentials. The purpose of the split is to keep secrets out of agent definitions, which are reusable, and accordingly `mcp_servers` offers no field for auth.

The two halves meet when a session is created and `vault_ids` attaches the vault:

```json
{
  "agent": "agent_abc123",
  "environment_id": "env_abc123",
  "vault_ids": ["vlt_abc123"]
}
```

Every vault credential belongs to a single MCP server URL, and the URL is what Anthropic uses to pair a credential with a declared server.

The halves also differ in how changeable they are. While a session is `idle`, `sessions.update()` can swap out `agent.tools` and `agent.mcp_servers`. That change is an override local to the session, and the agent object stays as it was. `vault_ids`, by contrast, is create-only. If a session might later gain another MCP server, attach the vault with that server's credential at the start.

Because the override is session-local, it won't repair a stored definition. An agent that already holds a custom tool named with the `ant__` prefix needs an agent update sending `tools` without that tool, the only update it accepts. A new session that would run with such a tool gets a 400.